A new volunteer has been asked to help triage issues and wonders whether there are model replies to learn from before answering anyone. There are three, inside the `review-issue` command of Anthropic's claude-cookbooks GitHub repository. The command lives at `.claude/commands/review-issue.md` and has Claude review an issue and draft a response. Under the heading Example Responses it gives these templates:

- The Bug Report Response confirms a broken link and invites a PR with signed commits.
- The Question Response explains the `cache_control` parameter, links to the prompt caching documentation and points to Discord.
- The Proposal Decline Response turns down a cookbook idea and lists questions for reframing it.

Each template opens with "Hi @username". The command classifies issues into six types in all, including spam, community resources and duplicates, but its Example Responses cover only these three.